**Q: I just started using Claude Code and keep seeing people mention "5.6" models. What are they, and do I get them by default?**

Claude Code 2.1.354 added two models: Claude Opus 5.6, with the model ID `claude-opus-5-6`, and Claude Sonnet 5.6, with the ID `claude-sonnet-5-6`. Both have a 1M context. The Claude Code changelog lists Opus 5.6 at $4/$20 per Mtok (million tokens) and Sonnet 5.6 at $2/$10 per Mtok.

With that release they became the default Opus and the default Sonnet on most plans and providers, though not all of them. One gap at release was Amazon Bedrock's Mantle endpoint (`bedrock-mantle`), where neither Opus 5.6 nor Sonnet 5.6 was available yet.